Stitching non-contiguous passages together with ellipses, rebuilding a clause from memory of how such clauses usually read, passing off a paraphrase as verbatim, and combining a heading with expected boilerplate all produce text that is not a true quotation. A sub-agent reviewing a document is barred from each of them. To mark a cell `state: answered`, it needs a `quote` copied character-for-character from contiguous text and retrievable at the `location` it cites. Anthropic's corporate-legal plugin (claude-for-legal repository) imposes this in its tabular-review skill.